A freelance translator gets an email inviting him to a client's style guide in Claude Docs. He works outside the client's company and wonders whether he can simply click through, and whether he may have his own assistant help with the text.

He needs a Claude account. People who are invited to a Claude Docs doc sign in to Claude to open it, and people in the owner's organization need a Claude account as well.

Once he is in, he can ask his own Claude to work on the doc, since invitees from outside the organization are allowed to do that. The limit is the access the client gave him. Claude acts with the permissions of the person who asks, so if he was given view access only, his Claude can't edit the style guide.